**Questions and Answers About Adding Kick to Claude**

*Where is the Kick plugin listed?*
It appears in the Claude marketplace on claude.com. The address of its page is claude.com/marketplace/plugins/kick-co, and from there it can be added to Claude.

*What is the plugin for?*
Four verbs sum it up: once it is added to Claude, the plugin serves to search, categorize, edit and report in Kick.

*How does Kick present itself?*
The marketplace listing calls Kick "the accounting ledger that helps you scale your judgment."

*Can it cover more than one company's books?*
The listing says so. It states that a user who connects to Kick can run custom reports, post journal entries, reconcile the books and categorize transactions across all of their businesses or clients.

*Which tools are action tools?*
Seven tools have names ending in `_act`. Three start with `transactions`: `transactions_act`, `transactions_transfer_matches_act` and `transactions_document_links_act`. The remaining four are `categories_act`, `classes_act`, `counterparties_act` and `rules_act`.

*Are there tools for documents and reports?*
Yes. Documents have two, `documents_query` and `documents_download`, and reports have `reports_query`. The plugin also includes `entities_query`, `activity_query` and `tasks_query`, together with a pair of context tools named `context_browse` and `context_resolve`.